# Governance of the MCP Filesystems Working Group

The Filesystems Working Group (WG) of the Model Context Protocol (MCP) is chartered to align MCP Resources, the primitive that addresses content by URI, with general filesystem semantics. Three leads run it, each in an initial term: Sambhav Kothari and Daniel Temesgen, both of Bloomberg, and Ola Hungerford of Nordstrom.

Authority in the group is layered, and the layer depends on the kind of decision.

**Decisions the leads make alone.** Meeting logistics and scheduling belong to the WG Leads, as does the priority order of proposals within the group. The leads may also triage and close SEPs (MCP's specification proposals) that fall within scope. That last power carries a condition that the other two do not: the rationale has to be documented.

**Decisions the group makes together.** Technical design within scope is settled by WG consensus, not by the leads acting autonomously.

**Decisions that go beyond the group.** Changes to the specification start with WG consensus and then move on:

| Change | Path |
| - | - |
| Additive spec change | WG consensus, then Core Maintainer approval |
| Breaking or fundamental spec change | WG consensus, then Core Maintainer approval plus wider review |
| Expanding the group's scope | Core Maintainer approval required |

**Membership.** Approval of a new WG Member rests with WG Member sponsors.

Under these rules, the leads can decide which proposal is discussed first, but they cannot alter the specification or widen the group's scope on their own authority.